Three URLs appear in a ferry operator's design sketch: one to review staff questions to Claude, one for the actions Claude takes, and one for uploads. The developer can drop two of them.

With Inference hooks, limited to Claude Enterprise organizations, Anthropic sends prompt frames, tool call frames and file frames (a frame is one signed request awaiting a verdict) to a single endpoint, with the same headers and signature. The body's `type` tells them apart. This Python routes to the developer's own handlers:

```python
def route(frame):
    if frame["type"] == "tool_call":
        return check_tools(frame["messages"][-1])
    if frame["type"] == "file":
        return check_upload(frame["file"])
    return check_other(frame)
```

A tool call frame has the same top-level fields as a prompt frame. A file frame holds a `file` object and lacks both `messages` and `model`, so shared code must not require them. File checks are in beta and need **Check files** on.